quote-build, the make-to-order quoting skill in the Claude for Manufacturing plugin, takes machine hours per operation from a labelled ladder: current routing, closed-job actuals, the confirmed design (rung 3) and first principles (rung 4). When routings and actuals are not available, the ladder starts at rung 3. If there is also no confirmed geometry estimate, it starts at rung 4. The skill requires both missing tabs to be named.